**When did the Claude terms change take effect?**

*I remember a notice about new terms for Claude users back in 2024. What was the actual date?*

The date was May 1, 2024. Anthropic, the company that makes Claude, updated its Consumer Terms of Service, and the changes took effect on that day. Anthropic published a support article about the update, summarized it at a high level and encouraged users to read the updated Consumer Terms of Service in full. According to that summary, the changes added clarity about paying for and managing a subscription to Anthropic's consumer services, such as Claude Pro, for people who had purchased their subscription via an app.